Keeping a cached prompt prefix alive for longer on the Claude API costs more up front: 2x the input price per write, compared with 1.25x for the standard lifetime. A request that misses the cache pays the write rate on the whole prefix and gets no read discount, whichever lifetime was chosen, so a miss is dearer on the longer one. These two options are the 1-hour cache duration and the default 5-minute cache duration of Claude prompt caching.